`bash_20250124` is the Anthropic-defined bash tool used in the Python orchestration mode example for the Claude API, a multiagent loop that runs on `claude-opus-5-6`. The example declares it with just two fields, a type and a name:

```python
BASH_TOOL = {"type": "bash_20250124", "name": "bash"}
```

No description or `input_schema` appears in the declaration, unlike the example's custom tools. The declaration does not run anything itself. The example's own code executes the requested commands locally.